**Claude Managed Agents session IDs in flagged messages**

A session ID on Anthropic's Claude Managed Agents service identifies the session that a flagged message came from. On Claude Platform, after reading such a message with the Safety Cases API (beta, part of the Compliance API), take the ID from `details.content`, the same way you would from a Transcript file. Flagged messages from some of these sessions return a 404 error. In that case, the ID comes from the message's Transcript file, which is in the workspace's Case bucket, the bucket that Anthropic writes such files to.